**Does the Hookify plugin come with anything that helps with rule syntax, or am I on my own when writing a rule?**

It includes a skill for that, named `writing-hookify-rules`. In Hookify, the Claude marketplace plugin for markdown-based behavioral guardrails, this skill is meant to be used when a user needs guidance on hookify rule syntax and patterns. Its description also lists requests that should bring it into play: "create a hookify rule", "write a hook rule", "configure hookify" and "add a hookify rule". The rules that the skill covers are markdown files configured with YAML frontmatter, with regex pattern matching across bash commands, file edits, user prompts, and session stops.